A car-rental chain's damage-report assistant runs on Claude, and its developer wants a pager rule for "our own bucket stopped receiving data." Her first draft pages only when an Admin API flag turns false.

That rule can miss an outage. With Enterprise Frontier Safeguards (EFS, in beta) and a customer-owned Amazon S3 bucket, the `healthy` field reports whether the latest check passed, and `last_checked_at` reports when that check ran. When a day's check ends without a result, both keep their old values, so a broken bucket can go on showing `healthy` as `true`.

The dependable signal is in the bucket itself. While the assistant sends requests, she should watch for new objects under `slab/` or `safeguards-data/slab/` and page when they stop arriving. The two API fields can stay as extra context, but they shouldn't be the only trigger.